The sailing-forecast briefing app at a small marina-software shop has an eval runner with a limit on how long each case may take in total. Its developer assumes that hitting the limit works like pulling a plug, and writes a code comment saying the Claude API call is cancelled at that point.

That comment overstates what happens. A per-case wall-clock ceiling does two things when it fires: it frees the slot for another case, and it stops further retries of the slow one. It cannot abort the underlying request, so the timed-out call may go on running in the background after the runner has moved on. The ceiling is still needed, because keepalives from a hung stream can defeat inactivity timers indefinitely. The runner fails the case and records it as a timeout instead of a zero.